# Questions from gateway administrators about server-side Auto mode checks

**An announcement mentions client-side and server-side checks. Which is which?**

For Claude Desktop on an LLM gateway, "client-side checks" is Claude Code's built-in safety check, which ends on February 16, 2027. "Server-side checks" is the review of Claude's Auto mode actions by the model provider behind the gateway.

**What has to happen before the built-in check ends?**

Four things: make the gateway pass the provider's review through, test Auto mode checks on one device, re-enable **Server-side Auto mode checks** if it was turned off, and update Claude Desktop on all devices.

**Is a test with one model enough?**

No. The provider must also run the review, so each model that users can select needs its own test.

**How is the setting re-enabled?**

Wait until the test passes. Then change `inferenceGatewayAutoModeServerChecks` from `false` to `true` everywhere it was set to `false`. Users have to quit Claude Desktop, reopen it, and start new sessions.

**What if the setting was off to keep session details from the provider?**

Consider first what the review sends to the gateway and the provider. The `safeguards` request field describes the session so that each action can be judged. Among its details are the Git branch, remotes, and number of changed files; a user name such as the device login or the part of the Git email before the `@`; permission rules; folder paths, including the home folder; and Auto mode rules, including those added by the organization or, in Code sessions, by the user.

**Does that information appear in gateway logs?**

It does if the gateway logs request bodies.